Marisol is training for a half marathon and spent weeks discussing her runs with Claude, using data from Apple Health. When she looked back at her month of Claude use, running was nowhere among the topics.

She was reading Claude's monthly recap, the Reflect page offered on Free, Pro, Max and Ultra plans (not Team or Enterprise) when memory is on. The gap is intended. The recap is designed to leave out several kinds of chats, including:

- incognito chats
- conversations that use a health integration, such as Apple Health or Health Connect
- conversations that used your linked accounts in Personal Finance, along with their titles

Her running chats belong to the second group. The time she had Claude open during those left-out conversations is still recorded.